A gardening-advice app wants its assistant to look things up only on a handful of horticultural sites. The developer asks where that restriction is set, given that the lookups don't seem to come from the agent's container.

In Claude Managed Agents (beta), `web_search` and `web_fetch` run on Anthropic's servers, not in the sandbox. These limits apply to them:

- the tool's own domain list
- the organization's web search and web fetch settings in the Claude Console
- in a `limited` cloud environment, the environment's allowed hosts as well

The horticultural sites go in each tool's domain list, and a `limited` cloud environment must also allow those hosts. `web_fetch` has a further restriction: it opens only URLs that have already appeared in the session.